Six Zoom Phone APIs for reading text messages appear together under two classic OAuth scopes: Sync SMS by session ID, List user's SMS sessions in descending order, Get SMS session details, Get account's SMS sessions, Get user's SMS sessions, and Get SMS by message ID. The lists are identical, and the scopes differ in whose information they view. The Zoom plugin's `classic-scopes.md` reference, in Anthropic's knowledge-work-plugins repository, describes the one for your own SMS information as `phone_sms:read` and the one for all users' SMS information as `phone_sms:read:admin`.